**Code review: summarizing `claude_skill_deleted` records in Python**

This function summarizes skill deletions read from the Compliance API feed, `GET /v1/compliance/activities`.

```python
def summarize(activity):
    return {
        "skill": activity["skill_name"],
        "removed": len(activity["deleted_version_ids"]),
        "first_version": activity["skill_version"],
        "personal": activity["scope"] != "organization",
    }
```

**The count can be wrong.** `deleted_version_ids` holds at most the newest 1000 version IDs. The exact number of removed versions is in `versions_deleted`, and the list is truncated whenever that number exceeds its length.

**The count is not always present.** `versions_deleted` is set when the deletion removed the skill's versions in the same request, which is the public API's cascading skill delete. In that case the feed writes one consolidated record, which can be reconciled against earlier version-created records, and does not write a version-deleted activity for each version.

**The version label is misleading.** On a deletion, `skill_version` is the latest version of the skill when it was deleted. The field's meaning shifts by event: the version created on `claude_skill_created`, the version after replacement on `claude_skill_replaced`, and the version scanned on `claude_skill_security_scan_completed`.

**Scope is not a boolean.** `scope` tells whether the skill is the member's own or the organization's. It can be `"organization"`, `"personal"`, `"unspecified"`, null or absent, so anything other than `"organization"` is not necessarily personal. `owner_user_id` is optional and nullable too. Both fields appear on the created, deleted and replaced skill activities.

```python
def summarize(activity):
    ids = activity.get("deleted_version_ids") or []
    count = activity.get("versions_deleted")
    return {
        "skill": activity.get("skill_name"),
        "removed": count,
        "ids_truncated": count is not None and count > len(ids),
        "latest_version": activity.get("skill_version"),
        "scope": activity.get("scope"),
        "owner": activity.get("owner_user_id"),
    }
```